**Q: I already have code execution turned on in my Claude API requests. Any version of that tool works for programmatic tool calling, right?**

No. Programmatic tool calling, where Claude's code calls your tools from inside a code execution container, needs the code execution tool at version `code_execution_20260120` or later. An earlier version doesn't meet the requirement. The version is the `type` of the tool entry in your `tools` list:

```json
{"type": "code_execution_20260120", "name": "code_execution"}
```

You also mark each tool that the code should be able to call by adding `"allowed_callers": ["code_execution_20260120"]` to its definition. Model support is a separate condition: Claude Haiku 4.5 accepts this tool version yet doesn't support programmatic tool calling.